**Q: Do I have to open an inbound port so Anthropic can reach cloudflared? I've always done that for webhooks.**

No. In an MCP tunnel stack on Claude Platform (research preview), cloudflared, Cloudflare's open-source connector, initiates outbound-only connections to the tunnel edge, the Cloudflare endpoints it dials. What it needs is egress. At runtime, allow port 7844 outbound over both TCP and UDP to these two ranges:

```
198.41.192.0/19
2606:4700:a0::/44
```

The first range is IPv4 and the second is IPv6. Cover both protocols in your rule, since the requirement lists 7844 for TCP as well as UDP. Traffic from Anthropic to your private MCP servers then arrives over the connections that cloudflared opened.